**Q: If an admin pushes `allowedMcpServers` mid-session, tools my plugin already registered vanish, right?**

Right, under Claude Code's sec-default mod. At `tool.list` it leaves out any tool whose entry says a `user`-tier plugin registered it (`registeredBy`) while its `tool.register` rule would refuse that tool. An `allowedMcpServers` arriving mid-session takes the tool away, and it comes back when the list goes. With no policy to read, or if the hook fails, every such tool is left out.

Organization plugins and built-ins keep their tools, and a server a person configured is not touched. One gap remains: an organization's own hook that writes an entry anew without `registeredBy`, or refuses the listing, keeps the tool from this rule.